Sealed Safety Data consists of prompts, responses, and model reasoning, all encrypted in Anthropic's format. Under Enterprise Frontier Safeguards (EFS), the beta that gives eligible organizations Zero Data Retention on Claude's most capable models, it is delivered to customer-owned storage, meaning a bucket in the customer's cloud account. The customer's team cannot read it, and the fact that the bucket is their own doesn't change that.